**Q: I've got an old .ppt and a .potx template to process, and I plan to script the XML changes in Python. Anything to know up front?**

Three points from the pptx skill in Anthropic's anthropics/skills repository apply. A legacy `.ppt` has to be converted first:

```bash
python scripts/office/soffice.py --headless --convert-to pptx file.ppt
```

The `.potx` needs no such step. It unpacks and packs the same way as a `.pptx`, but the output should keep the `.potx` extension. For your script, parse with `defusedxml.minidom`. Avoid `xml.etree.ElementTree`: round-tripping OOXML, the XML format inside these files, through it rewrites namespace prefixes and corrupts the deck.